`web_tools.enabled` (`CMA_WEB_TOOLS__ENABLED`) controls whether agents on a self-hosted Claude Managed Agents server can use the two web tools, `web_search` and `web_fetch`. Its default is `false`. That default is conditional, however: if any other `web_tools` setting is set, such as `web_tools.allowed_domains`, the default becomes `true`.